**Q: I wrote my Okta JWT to a file once this morning for the `ant` CLI. Is that enough for an all-day session?**

For a long-running shell, refresh the file on a timer. With Workload Identity Federation (WIF), the `ant` CLI finds your identity token in the file named by `ANTHROPIC_IDENTITY_TOKEN_FILE`. It rereads that file on each exchange, meaning every time it trades the Okta JWT for a short-lived Anthropic access token. Whatever the file holds at that moment is what gets used.

Okta does not place a token in your runtime the way AWS, Google Cloud or Kubernetes do, so the refresh is your job. Schedule something that calls Okta's `/v1/token` endpoint and writes the new JWT to the same file, and `ant` picks it up at its next exchange.